A solo developer is adding a streaming tutor chat to a language-learning app written in Ruby. His habit is to paste whole documentation pages into the conversation with Claude, which fills the context with Java samples and batch instructions that have nothing to do with the job.

The `claude-api` skill, an open-source Agent Skill bundled with Claude Code, avoids this through progressive disclosure: Claude loads only the documentation that is relevant, and does not load everything at once. Three things decide relevance. The first is the project's language, the second is the surface (the Messages API or Claude Managed Agents, which is in beta), and the third is the task at hand, such as tool use, streaming or batches.

For this app, that means Ruby material on streaming with the Messages API. The developer asks Claude to build the chat, or types `/claude-api`, and skips the pasting.